**Q: My Zoom RTMS media socket is receiving messages with numbers like 14 and 17 in `msg_type`. How do I tell which is audio and which is transcript?**

Each kind of media has its own message type. The Zoom plugin's RTMS connection architecture reference, in anthropics/knowledge-work-plugins, lists the ones the media server sends to your client:

- 14: Audio Data
- 15: Video Data
- 16: Screen Share Data
- 17: Transcript Data
- 18: Chat Data

So your 14s are audio and your 17s are transcript. All five arrive on the media WebSocket, the data-plane connection, after the media handshake (msg_type 3 and 4). A msg_type 12 on the same socket is a Keep Alive Request rather than media.